**My dev machine authenticates Claude Code with an API key. Can I use Remote Control with that, and can it start in accept-edits mode?**

An API key won't work, because Claude Code Remote Control doesn't support them. The local machine running the session must be signed in with your claude.ai account.

Once it is, you can choose the starting permission mode when you launch the local session by passing `--permission-mode`:

```bash
claude remote-control --permission-mode acceptEdits
```

This starts the session in Accept edits, where Claude creates and edits files in your working directory without prompting. For a session you started yourself, the web or mobile app then lets you switch among Manual, Accept edits, Plan, and Auto, with Auto subject to the auto mode availability requirements.